**I'm porting my Claude token-counting script to Microsoft Foundry. I assume I keep `Authorization: Bearer` and swap in the Foundry key?**

Change the header name too. A Claude token-counting request on Microsoft Foundry authenticates with `api-key: $ANTHROPIC_FOUNDRY_API_KEY` instead of an `Authorization: Bearer` header, and the key appears with no `Bearer` word in front of it. The other two headers match a call to `api.anthropic.com`: `Content-Type: application/json` and `anthropic-version: 2026-10-21`.

```bash
curl https://$ANTHROPIC_FOUNDRY_RESOURCE.services.ai.azure.com/anthropic/v1/messages/count_tokens \
    -H 'Content-Type: application/json' \
    -H 'anthropic-version: 2026-10-21' \
    -H "api-key: $ANTHROPIC_FOUNDRY_API_KEY" \
    -d '{"model": "claude-opus-5-5", "messages": [{"role": "user", "content": "Hello, world"}]}'
```

This request counts the Message's input tokens and does not create the Message.